Whether to bid on a job is a human's call in the claude-for-manufacturing plugin. The `customer-inquiry-intake` skill can recommend, but what it produces stays a `draft` until an estimator rules, and no one else can mark it `confirmed` or `declined`. The RFQ-to-quote sequence, Chain 1, has a gate at this point ahead of its handoff. The intake form stores which of the three values applies in `bid_decision_state`.